A repository's REVIEW.md may go unapplied during a pull request review, for instance when the file is a symbolic link or when the pull request is very large. Starting with the Claude Code 2.1.285 release, users are told when that has happened. The notice appears in the check run produced by Code Review.